The `tool_use_id` field holds a different kind of ID depending on its block in programmatic tool calling, the Claude API feature where Claude's code calls tools through code execution version `code_execution_20260120` or later. In the `tool_result` that a developer sends, it is the `toolu_...` ID of the programmatic `tool_use` block, such as `toolu_abc123`. In the final `code_execution_tool_result` that the API returns, it is the `srvtoolu_...` ID of the code execution call, such as `srvtoolu_xyz789`.